**Q: When someone chats with Claude for M365, what identifying information is attached to the request that goes to the model?**

Every Claude for M365 request for a model response includes three values: the add-in's name, a random identifier for the device, and a session ID. For a chat message, the session ID is simply the ID of the conversation.

What else is attached depends on the sign-in. With a Claude account sign-in, the user's account ID is added. In third-party platform deployments, where the model endpoint is your own Vertex AI, Bedrock, Azure, or gateway endpoint, the requests include neither an account ID nor an email address.